`output-300k-2026-03-24` is a beta header used with the Message Batches API. When a batch request to Claude Haiku 5.5 includes it, the model supports up to 300k output tokens. The capability is in beta and applies to the Message Batches API, while the synchronous Messages API limit for Claude Haiku 5.5 is 128K output tokens. Batch API requests also receive a 50% discount on input and output pricing.

```
output-300k-2026-03-24
```